In a travel booking assistant, the developer wants Claude to skip the reasoning it does up front, and needs to know which of the app's selectable models permit that. The setting that turns off up-front thinking is:

```
thinking: {type: "between_tools"}
```

Support can be checked through the Claude Models API. Inside each model's `capabilities` object, `thinking.types.between_tools` reports whether the model accepts this value. If `supported` is `false`, sending `"between_tools"` to that model produces a 400 error, so the app should leave the setting out for it.

A `true` value doesn't guarantee that every request succeeds. The API may still reject one on other grounds, for example when the request's effort level is one the model doesn't allow together with `"between_tools"`. If a supported model returns an error, the effort setting is one thing to inspect.